A subtitle translation service packs film dialogue into requests sized by token counts measured on Claude Haiku 4.5, and it quotes studios a price from the same numbers. In a test on Claude Haiku 5.5, identical scripts register as noticeably larger.

The tokenizer, which splits text into tokens, is different. Claude Haiku 5.5 uses the same newer tokenizer as Claude 4.7 and later models, so the same text counts as approximately 30 percent more tokens than on Claude Haiku 4.5. A script measured at 10,000 tokens would come to roughly 13,000, though the exact increase depends on the content.

Request and response shapes don't depend on the tokenizer, but anything measured or budgeted in tokens changes. The developer should recount the prompts, revisit `max_tokens` so translations have enough room, and redo the cost estimates behind the quotes.